**Our MCP tool definitions eat up a lot of context in Claude Desktop. Is there a setting that loads them only when needed?**

Yes. On third-party (3P) deployments of Claude Desktop, the managed-configuration key `toolSearchEnabled` controls this. It is a boolean, labeled "Enable tool search," and it has been available since version 1.21459.0. With tool search on, Claude loads MCP tool definitions only at the point it needs them, which saves context.

Check your provider before relying on it. The key has no effect when the deployment connects to the Claude API. It also does nothing on Vertex AI, Bedrock or Bedrock Mantle if no base URL is set.